**`paths` and `document_ids` on `file_upload`**

`file_upload` sets the files on a file-input element, identified by `target: RefTarget` (a referenced element). The files come from `paths`, which point to the filesystem of your executor (the code running the browser), from `document_ids` that your application has staged, or from both; at least one must be supplied. This member of the Claude API's browser use tool is disabled by default and should stay off unless you need it. Enable it in `configs`:

```json
{
  "type": "browser_toolset_20260801",
  "configs": { "file_upload": { "enabled": true } }
}
```